Before pushing edits to C# or project files in the official C# SDK for the Claude API, a contributor should format and lint the code. Compiling both the root `Anthropic.sln` and the examples solution, `examples/Anthropic.Examples.sln`, takes a single command:

```bash
./scripts/build
```

That command is one of five entry-point scripts that the CLAUDE.md of anthropics/anthropic-sdk-csharp lists, written together as `./scripts/{bootstrap,build,test,format,lint}`.